**When a Claude Code policy hook fails, I assumed Claude only gets a generic "hook failed" notice. Is that right?**

No. With exit code 2, the script's own message is put in front of Claude. In Claude Academy's example, a `PostToolUse` hook checks an insurer's endpoint files against rule 4 of the `secure-api-review` skill, which keeps fields tagged pii out of logs and error messages. After an edit that logs a customer's name, Claude sees:

```text
secure-api-review rule 4: a pii field reaches a log or an error message.
claims-api/routes/status.py:10: policy_holder_name
```

The first line names the broken rule. The second gives the file (`claims-api/routes/status.py`), the line (10) and the field (`policy_holder_name`). The hook cannot undo the edit, but Claude can use these details to fix the line.